**How do I know a webhook POST really came from Anthropic and not from someone who found my URL?**

Check the signature before you act on the payload. Organization webhooks, a beta feature of the Claude API that sends events about your organization to a URL you register, follow the Standard Webhooks specification. Every delivery includes three headers: `webhook-id`, `webhook-timestamp`, and `webhook-signature`.

To verify one, you need the endpoint's signing secret, the `whsec_`-prefixed value returned when you create the endpoint or replace its secret. Any library that implements Standard Webhooks can do the verification with that secret, so no Anthropic-specific verifier is required. Treat an event as untrusted until the check passes.